`session.status_terminated` and `session.status_idle` are the two event types that can end a loop consuming a Claude Managed Agents session stream. The first always ends it. The second ends it only when `event.stop_reason.type` is something other than `requires_action`. In the TypeScript SDK:

```ts
const stream = await client.beta.sessions.events.stream(session.id)

for await (const event of stream) {
  if (event.type === 'session.status_terminated') break
  if (event.type === 'session.status_idle' && event.stop_reason.type !== 'requires_action') break
}
```